Dana maintains an overnight CI job that lets Claude Code update dependencies while nobody is watching. She configured it to keep trying whenever the service is busy, yet one morning the log shows a request that gave up on a `429` error.

The setting she used is Claude Code's retry watchdog:

```bash
export CLAUDE_CODE_RETRY_WATCHDOG=1
```

It is meant for unattended sessions and keeps retrying `429` and `529` capacity errors past `CLAUDE_CODE_MAX_RETRIES`. A spend limit is one of its exceptions. For a request outside fast mode, Claude Code stops retrying when the `429` is for a usage-credit spend limit, or for a gateway spend cap that resets on a schedule. This behavior requires Claude Code v2.1.239 or later. Dana should therefore check whether her job reached one of those two spending ceilings before she assumes the watchdog was ignored.